Checking for issues appears twice in the names of the tools Claude has for working on a Bubble app, in `check_app_issues` and `check_node_issues`. The same tool list also contains `apply_changes` and `acknowledge_undo_recovery`. All four are published in the Claude marketplace listing for Bubble, a visual app builder, as tools of the Bubble MCP, which is in beta.